# How to lay out a raw data flow with the Zoom Meeting SDK on Electron

These steps follow the Raw Data Pattern page in the `meeting-sdk` skill of the Zoom plugin, a partner-built Claude plugin kept in the `anthropics/knowledge-work-plugins` repository on GitHub. That page treats raw data flows as advanced work that requires hardening.

1. **Join the meeting, then enable the raw data module.** The pattern places the enabling step after the join.
2. **Subscribe to the relevant streams.**
3. **Move frames or samples through a controlled IPC/data path.** IPC is inter-process communication, the means by which one process hands data to another.
4. **Apply backpressure, buffering and clean shutdown handling.** Backpressure limits incoming data when the consumer falls behind, and buffering holds data until it is processed.

Once the four steps are laid out, check the design against the three risks that the Raw Data Pattern page names.

- **Is frame handling bounded?** If it is not, the flow carries performance overhead.
- **Are the raw buffers protected?** Sensitive data can be exposed if they are left unprotected.
- **Do the versions of the native addon dependencies match?** A native addon is a compiled module that the application loads, and the page lists version mismatch in these dependencies as a risk.

The first two risks are conditional in the page's wording, since each one arises when a specific safeguard is missing. The third is stated without a condition.